**Quoting didn't protect my leading `@`**

*I want a Claude agent literally named "@triage". I put it in double quotes in my `ant` heredoc, figuring that quotes make it plain text.*

Quotes don't switch the behavior off, since a quoted `"@..."` string is how a file reference is written. In a stdin body or a structured flag value, the `ant` CLI treats a leading `@` as a file to load. Escape it as `\@`, either unquoted or in single quotes:

```sh
ant beta:agents create <<'YAML'
name: '\@triage'
model: claude-sonnet-5-6
YAML
```

In a JSON body the escape is written `\\@`. Escape text that you don't control as well, or `ant` sends the local file that the string names.